**Admin API and organization management additions in the Anthropic PHP SDK**

Telemetry destinations were added to the Admin API in version 0.58.0 of the Anthropic PHP SDK (2026-10-14), which also introduced a telemetry destination test endpoint. Workspace rate-limit updates joined the Admin API in version 0.60.0 (2026-10-20). Version 1.6.0 (2026-11-05) added support for signing organization members out everywhere.